**Q: Far more vulnerability reports are coming. Any practical tooling advice from Anthropic?**

Two suggestions appear as a practical tip in Anthropic's article "Preparing your security program for AI-accelerated offense." One is to look into open source software and third-party services that evaluate the reachability of vulnerable code. The other is to build automated processes that continuously deliver new software updates to your IT and production infrastructure. Anthropic ties that delivery to regression testing on the updates, which is how a team gains confidence that it can deploy them quickly. The tip accompanies the article's advice to plan for an order-of-magnitude increase in finding volume.